**Q: Claude just produced my agent config and I've saved the file. I can ship it as is, since generated agents don't need checking, right?**

The plugin-dev plugin's AI-Assisted Agent Generation Template (agent-development skill, anthropics/claude-plugins-official) says otherwise: "Always validate generated agents." It names two checks. The first covers structure and uses a script, with `agents/your-agent.md` standing for your own agent file:

```bash
# Validate structure
./scripts/validate-agent.sh agents/your-agent.md
```

The second check is whether triggering works, meaning whether the agent activates when it should. For that, the template says to test with realistic invocation phrasings. It gives no command for this second check, so the script and the phrasing test are separate steps, and the template lists both for generated agents.